Jonas runs a nightly script for a small agency, and one night the call that starts an automated coding session fails with a server error although nothing in his request has changed. His script posts to the routine fire endpoint, `POST https://api.anthropic.com/v1/claude_code/routines/{routine_id}/fire`. This experimental Claude Code endpoint starts a run of a routine, which is a prompt, repositories and connectors saved in Claude Code on the web.

The response was HTTP 500 with error type `api_error`, which this endpoint uses for an unexpected server error. The right handling is to retry with exponential backoff, meaning that each wait between attempts is longer than the previous one by a multiplying factor. If the error persists, Jonas should contact support and include the request ID. His loop should stop at the first `200 OK`, because every successful request creates a new session.